During a long eval run, a QA analyst sees only a final average. When the score drops, she can't tell which run slipped or which test cases failed, so she reruns everything with scattered print statements.

Two helpers defined in the Python notebook of the Claude Cookbook guide "Cost Optimization on the Claude API" give her a line per eval trial. `trial_header()` prints the column names, and `trial_row(label, trial, res, note="")` prints config, trial, pass/n, requests, $ / task, $ / 10k tasks (per-task cost times 10,000) and the trial's list of misses. The values below are made up:

```python
trial_header()
res = {"correct": 8, "n": 10, "per_task": 0.12, "turns": 35,
       "misses": ["case-3", "case-7"]}
trial_row("baseline", 1, res, note="first run")
```

That row shows 8/10, $0.1200 per task and $1,200 per 10k tasks. A trial with no misses prints a dash, and a note appears in parentheses at the end.